A developer at a freight brokerage has an agent audit invoices in bulk, and her dashboard crashes whenever a job finishes in a way her switch statement didn't expect. She also isn't sure the error text can go into her logs.

In Claude Managed Agents (beta, header `managed-agents-2026-04-01`), that job is a workflow run: the execution of a program the agent wrote to coordinate many agents. Its `workflow_run.status_ended` event carries a `result`, and an error result has this shape:

```json
{"type": "error", "error": {"type": "timeout_error", "message": "..."}}
```

The `message` is safe to log. Her switch needs two default branches. If `result.type` is a value she doesn't recognize, she records the run as having ended some other way. If `error.type` is unfamiliar, she still treats it as an error.